**Does the Claude Agent SDK skip `~/.claude.json` when I exclude the `"user"` source? And what about the MCP servers defined in it?**

The file itself is never skipped because of that option. The Claude Agent SDK reads the global `~/.claude.json` config with any value of `settingSources` (`setting_sources` in Python), including an empty array. To relocate the config, set `CLAUDE_CONFIG_DIR` in `env`.

The MCP servers in the file do depend on the sources you choose. User-scope servers load when the list includes `"user"`, and local-scope servers load when it includes `"local"`. To get both kinds, include both sources, or omit the option, which is equivalent to `["user", "project", "local"]`.